Tier 1, Required Consents, is the top contract tier in the integration-management skill of Anthropic's claude-for-legal corporate-legal plugin. It holds every contract named in the purchase agreement's Required Consents schedule, and being named there overrides the tier to 1 regardless of how the contract's assignment mechanism was classified. These contracts carry a hard deadline and consent must be obtained. Their tracker entries have the `pa_deadline` field, where PA stands for purchase agreement, populated from that schedule.